Reviewing her team's numbers in the Claude Console, a staff engineer sees a very high approval percentage and assumes developers are clicking yes on nearly everything Claude Code proposes. Several of them say they rarely see a prompt.

Both can be true. **Suggestion accept rate**, shown to API customers in the Claude Code dashboard at platform.claude.com/claude-code, is the percentage of permission decisions for the Edit, Write, and NotebookEdit tools that were approvals. Those approvals include ones given by a permission mode, a rule, or a hook, alongside the ones a person gives. A team that approves edits through such settings adds approvals to the rate without anyone answering a prompt, so she shouldn't read the figure as a count of manual choices only.